If your organizations already take part in Anthropic access programs, list those programs for your Anthropic account team or for Anthropic support when you plan to get Enterprise Frontier Safeguards. The reason is that this Claude Platform beta is incompatible with some of them. One pairing is explicitly allowed: an organization can have EFS alongside the Cyber Verification Program.